A warehouse supervisor who used Claude from his wrist last month says it no longer works with his company account. Renata, the organization's administrator, shares the role with two colleagues and doesn't remember anyone touching it.

An organization setting turns Claude for Apple Watch on or off, and changes to it are logged in the Compliance API. Renata requests `GET /v1/compliance/activities` and reads the `updates` array of each `ClaudeOrganizationSettingsUpdated` activity, the record of changed organization settings. The entry to find has the type `claude_for_apple_watch_enabled`:

```json
{
  "type": "claude_for_apple_watch_enabled",
  "previous_value": true,
  "current_value": false
}
```

This example shows the setting going from on to off. `previous_value` and `current_value` are optional booleans that may also be null. If the first page holds no match, she continues paging until `has_more` is `false`.